**My collector's hostname resolves to a private-network IP, and my Claude API telemetry destination reports `invalid address`. What counts as invalid? Would a flaky DNS server cause it too?**

Your private-network address is the cause. For Claude API telemetry destinations (registered OpenTelemetry endpoints), an address is invalid in two cases. Either the DNS answer says the endpoint's hostname doesn't exist or has no address, or the address the API would connect to isn't publicly routable or is reserved, for example a loopback, link-local, private-network or cloud-metadata address.

The API doesn't connect to such an address. It retries the delivery a bounded number of times, as it does after a timeout.

A flaky DNS server is classified differently. A timeout or server failure of the DNS lookup is a temporary DNS failure, not an invalid address.